**Q: I've built plenty of RPC services. Did MCP invent its own message format, or is it based on something I'd recognize?**

You'll recognize it. The data layer of the Model Context Protocol (MCP) implements an exchange protocol based on JSON-RPC 2.0, and that protocol defines the message structure and semantics for client-server communication.

Within this layer, MCP defines capability and version discovery, which lets a client learn what a server supports. It also defines the core primitives, such as tools, resources, prompts and notifications. Connection establishment, message framing and authorization are not data layer concerns. They belong to MCP's other layer, the transport layer, which conceptually sits outside the data layer.